Three destinations must be reachable from the egress gateway of self-hosted Claude Managed Agents on Kubernetes, namely your server, DNS, and the Kubernetes API. When upgrading from 0.17.0 or earlier, verify that the gateway gets to all of them without relying on its list of internal address ranges. Remove any IPv6 range from that list too, because the chart won't accept one. The list is `egress.gateway.internalCIDRs`.